**Q: Out of the box Claude is general purpose, so how would we make it fit our firm's data and ways of working? I keep seeing different terms and can't tell them apart.**

A: Anthropic's guide "Claude for the financial industry" names three building blocks for customizing Claude to a firm. Connectors give Claude access to the firm's data. Skills teach Claude how to complete specific tasks in a repeatable way. Plugins are the packaging layer: they bundle skills, subagents and connectors into installable packages for a specific job. In short, connectors concern data access, skills concern repeatable tasks, and plugins bring those pieces together for one job.